One million tokens is the most that a single Claude API request to Claude Opus 5.5 can hold, and Claude's answer counts toward that total. This figure is the model's context window. To see how much of it a planned request's input would take, an app can call `client.messages.count_tokens()` with `model="claude-opus-5-5"`, the identifier for Claude Opus 5.5, and read the number of input tokens that comes back.